**Most of my posts are offers, since that's what brings in money. What balance does the social-content-engine skill go for?**

Offers get about a fifth of the calendar. This skill in Anthropic's Small Business plugin holds that a calendar that is all promotion stops working, so it aims roughly for this mix:

- 40% useful: teaches something, such as "What that rattling noise usually means" for an HVAC business
- 30% proof: real work and real customers
- 20% offer: the actual ask
- 10% people: who the owner is

The skill singles out proof posts, such as a finished install shown before and after. It says these are the ones owners underuse and the ones that perform, and for that reason it has Claude ask for job photos.